While reviewing a teammate's pull request at a university research lab, Kofi notices that the request which changes a member's role has no line stating a version. He wants to know whether the omission is a mistake and what such a line would look like.

The code calls the Claude API's Update User endpoint, `POST /v1/organizations/users/{user_id}`. This endpoint accepts a header named `anthropic-version`, whose value is a string. The header is optional for Update User, so the teammate has not left out anything required. Kofi suggests matching the documented example request, which sends `anthropic-version: 2026-10-21`:

```bash
curl https://api.anthropic.com/v1/organizations/users/$USER_ID \
    -H 'Content-Type: application/json' \
    -H 'anthropic-version: 2026-10-21' \
    -H "Authorization: Bearer $ANTHROPIC_API_KEY" \
    -d '{"role": "user"}'
```

The version travels as an HTTP header, separate from the `user_id` path parameter and from the `role` value in the JSON body.